**Charter history of the MCP File Uploads Working Group**

The charter of the Model Context Protocol (MCP) File Uploads Working Group recorded two entries in its changelog. The initial charter was dated 2026-04-23. A change on 2026-10-21 added file downloads to the group's scope as a secondary item, covering how a tool returns a file that is too large for a JSON-RPC message or needs authorization to fetch.